A software engineer who has moved into a genomics core facility is handed a project folder and finds two count tables for the same cells. One lists genes, and the other lists antibodies. He asks what kind of experiment produces both.

The experiment is CITE-seq. As the totalVI reference in the scvi-tools skill of Anthropic's Bio-Research plugin describes it, CITE-seq combines two measurements. The first is scRNA-seq, single-cell RNA sequencing, which captures the transcriptome. The second is protein surface markers, measured as antibody-derived tags, abbreviated ADT. His gene table is the transcriptome half and his antibody table is the ADT half. Because the data has these two modalities, the reference (`citeseq_totalvi.md`) analyzes it with totalVI, which models RNA and protein jointly.